**Q: I'm putting together an on-call runbook for our Claude-powered service. Where should the "what does this EFS error code mean" link point?**

Point it at the Enterprise Frontier Safeguards (EFS) troubleshooting guide for platforms, meaning companies like yours that serve Claude to customers:

https://platform.claude.com/docs/en/manage-claude/enterprise-frontier-safeguards/platforms-troubleshooting

Error codes are one of three topics in that guide. It also deals with refused changes and with missing controls, so the same link can serve three runbook entries: someone got an error code, someone tried a change that was refused, or someone can't find a control. Add a note in the runbook that EFS is in beta and is available under your agreement with Anthropic, including the Commercial Terms of Service and the Service Specific Terms.